Before a Claude Enterprise organization can create or replace the Claude Code managed settings of an RBAC Group through the Claude API, it needs the right kind of credential. The Set RBAC Group Claude Code Managed Settings endpoint, part of the beta Claude Code Managed Settings API, accepts an Admin API key issued at the organization level. That key must hold the write scope for these settings, which is named `write:claude_code_managed_settings`.